Hard delete is what Claude Managed Agents performs when you delete a vault or one of its credentials. A vault, a beta feature, groups the third-party credentials of an end user. After deletion the record is not retained, so nothing is left to consult later. Archiving is the alternative for cases that call for an audit trail, since it purges secret values but leaves the record behind.